**Disabling a Claude add-in feature only on certain files**

Some rules for Claude's Office add-ins should apply to particular documents, for instance files with specific sensitivity labels, rather than everywhere. The `disabled_features` key is not the tool for that kind of scope. Claude for M365 handles it with policy statements, and a statement lacking a resource gives the same result as `disabled_features`. Full details of both keys come from running `/claude-for-msft-365-install:access-policies` or `/claude-for-msft-365-install:manifest` in the setup wizard. The key that holds these statements is `access_policies`.